**Before I experiment with a marketplace's default installation setting: can I put it back to "never set" afterward?**

No. Once a plugin marketplace has a `default_installation_preference`, it keeps one. The Claude Enterprise Plugins API cannot set the field back to `null`, and the same holds in claude.ai. You can still write a different value later.

The untouched state is easy to misread. An organization marketplace whose default was never set reports `not_available` while holding no setting at all. Its first write therefore counts as a change, even when the value you send is `not_available`. After that first write the ordinary rule applies: sending the value that is already set changes nothing.